Any Linear workspace able to reach the server could install the agent in the old claude-cookbooks version of the Linear × Claude Managed Agents example. The claude-quickstarts version closes that opening. Ownership of the bridge goes to whichever workspace installs the agent first, and later installs from other workspaces are turned away. To let a second or third workspace in, list it in `LINEAR_ALLOWED_ORG_IDS`.